# True or false: Claude's thinking behind the OpenAI-compatible endpoint

Each statement below is about Anthropic's OpenAI SDK compatibility layer, which serves Claude models to OpenAI SDK clients through Chat Completions. Thinking is the reasoning that Claude does before it answers.

**1. "Claude Sonnet 5.6 needs a `thinking` field before it will think."**
False. On Claude 5 and later models, and on Claude Mythos Preview, thinking is on by default and the field should be omitted.

**2. "A budget of 1,000 tokens is valid on Claude Sonnet 4.6."**
False. Models outside the group in item 1 take `{"type": "enabled", "budget_tokens": N}`, and `N` starts at 1,024.

**3. "With `max_completion_tokens` at 2,000, a `budget_tokens` of 2,000 is too large."**
True. The budget has to be less than the output limit, and equal is not less. The limit is `max_tokens` or `max_completion_tokens`, depending on which one the request sets.

**4. "Sending `{"type": "adaptive"}` selects adaptive thinking."**
False. The layer answers that value with a 400 error.

**5. "An `enabled` request can still end up as adaptive thinking."**
True. Some models reject `enabled` in the native Claude API, and for those the layer converts it to adaptive thinking.

**6. "On those converting models, `budget_tokens` can be left out of the `enabled` object, because it does nothing."**
False. It has no effect there, yet it remains required.

**7. "The reasoning can be read from the Chat Completions response."**
False. The layer leaves Claude's thinking out of its responses. Summarized thinking can be returned by the native Claude API.